# Worked Example: Scoping an Unscoped Cost Request

A developer asks for lower Claude API costs and names no files. The repository has a request builder, an agent loop and a batch job, with no eval and no logged usage.

**Scope.** Since nothing was named, all three call sites are audited. Had the developer pointed to one directory, that directory alone would have been the scope.

**Platform.** The audit determines where requests go: first-party Anthropic API, Claude Platform on AWS, Claude Models on Google Cloud (Anthropic managed), Bedrock, Vertex or Foundry. Suppose the code targets Bedrock. Features differ by platform, so a lever is a candidate only if Bedrock offers the feature behind it.

**Levers without an eval.** Free wins, which cut cost without cutting quality, can still be proposed, with prompt caching as one example. Budgets, effort, model choice and multi-model architectures are tradeoffs and wait for an eval.

**Baseline.** The preferred order is free history, then a paid run, then a labeled estimate from the code and any Console bill figure. With no logs or reports here, history is out. With no eval, the paid run means replaying a representative sample of real requests. Its expected cost is stated from token estimates and live pricing, and the developer approves it first.

**Roll-up.** The run's `usage` objects are totaled per task rather than per request, pricing regular input, cache writes, cache reads and output separately. The published structure puts cache writes at 1.25x input for the 5-minute duration and 2x for 1-hour, with cache reads at a model-dependent fraction of base input. Current values are fetched from the pricing page rather than recalled.